**Q: I thought Claude Code cloud sessions could only run on Anthropic's infrastructure. Ours have to run inside our company network. Is that a dead end?**

Anthropic-managed is the default for cloud sessions, but it isn't the only choice. Claude Code self-hosted environments run cloud sessions on your organization's own infrastructure, and they exist for sessions that must run inside your network.

Setup means deploying runners, and the feature is available on Team and Enterprise plans. Once your organization's environment is in place, a user starts a cloud session and picks that environment, and Claude runs on your infrastructure.